Receiving a file's expiry time only when one was set is how the Claude Files API treats requests that still carry its old beta header. That header is `files-api-2025-04-14`. Go code written during the beta may still send it, and such code can move to `client.Files` with no beta header at all, which requires Go SDK 1.65.0 or later. On `client.Files` without the header, a file with no expiry shows the zero `time.Time` in `ExpiresAt`.